**Total beginner question: is there an API for finding out about Claude's models, and what does it look like in C#?**

There is, and it's called the Models API. The Anthropic C# SDK exposes it on `client.Models`, with one call for listing and one for fetching a single model.

```csharp
var page = await client.Models.List();
await foreach (var m in page.Paginate())
{
    Console.WriteLine(m.ID);
}

var one = await client.Models.Retrieve("claude-opus-5-6");
```

`List()` returns a page. Call `Paginate()` on it and consume the result with `await foreach`, reading each model's identifier from `m.ID` (both letters are capitals). `Retrieve` is the direct route once you have an ID: pass the string, and it fetches that one model.